**Clients that never opted into MCP Tasks**

Some Model Context Protocol clients send requests whose capabilities make no mention of the Tasks extension. Such a client must never be given a task, even when the work will be slow. A server therefore inspects the per-request capabilities for the `io.modelcontextprotocol/tasks` extension first, and only after finding it may the server respond with a task handle, the `CreateTaskResult`.